A `400` error stating that a repository URL must be on `github.com` can be misleading on a self-hosted Claude Managed Agents server. The server sends that message for a URL whose host isn't on its list of allowed Git hosts, whichever hosts the list contains. When the message appears, compare the URL's host with the entries in `git.allowed_hostnames`, which match hostnames exactly.